At a regional food bank, a volunteer programmer is asked to connect the donation-sorting agent to an MCP server under the agent's own identity. The director offers the organization's Admin API key, reasoning that it must open every door.

That key won't work here. Setting up workload authorization grants in Claude Managed Agents (a request-only beta on the Claude API that lets an agent call an OAuth-protected MCP server as itself) doesn't support Admin API keys. The volunteer can authenticate through CLI sign-in, Workload Identity Federation, or a Developer API key.

What the director should arrange is permission to create vaults and credentials in the workspace where the agents run. In the Default Workspace, the `developer` organization role has that permission. In any other workspace, the Workspace Developer role provides it.